A bakery chain posts Claude charges to each shop's ledger automatically, and its developer wants the job to halt if a row went missing. The Usage and Cost Analytics API supplies its own control figure: the same cost request with both group-by values removed returns one row totaling the range.

```python
from decimal import Decimal
import anthropic

cost = anthropic.Anthropic().beta.organization.analytics.cost
month = dict(starting_at="2026-11-01T00:00:00Z",
             ending_at="2026-12-01T00:00:00Z", limit=1000)

rows = cost.list(group_by=["claude_project_id",
                           "tags.claude_project[cost_code]"], **month)
summed = sum(Decimal(r.cost.amount) for r in rows)
total = sum(Decimal(r.cost.amount) for r in cost.list(**month))
```

Here `cost_code` is the key of a project tag, a label on a claude.ai project. The Python SDK fetches every page, and `amount` is a decimal string in cents. The two figures match apart from rounding in the last few decimal places, so the check needs a small tolerance. Both groupings are in beta, for Claude Enterprise organizations with access to project tags.